**Our backend ran a custom tool after the agent already showed `paused`. Is that a bug in self-hosted Claude Managed Agents?**

It's a known limit of pausing. Your application can start a custom tool call even at `paused`. MCP calls and custom tool calls that were already sent can also finish, even when the session history shows them as interrupted. Stop your application, and use the tool's own records to learn what really ran.

Rely on those records for related activity as well. MCP tool listings can retry after a pause, and web searches and web fetches can run without showing up in the session history at all.